# How to confirm that a Docker-hosted Claude Agent SDK agent remembers after a restart

The Claude Cookbook notebook "Hosting your agent" (published May 22, 2026) runs a Python Claude Agent SDK research agent in Docker behind an HTTP server on port 8000. A session is one conversation, meaning the prompts, tool calls and results that the SDK writes to disk so it can be resumed. These steps test whether a session outlives its container process.

1. Send two prompts to `/sessions/demo-1/messages`, and write down the `session_id` reported at the end of each response.
2. Restart the container, then ask a question that only the earlier history can answer:

```bash
cd hosting/docker && docker compose restart && sleep 3
curl -N -s -X POST http://localhost:8000/sessions/demo-1/messages \
  -H 'Content-Type: application/json' \
  -d '{"prompt":"Summarize what we have discussed so far."}'
```

3. Watch the stream. The `-N` flag turns off curl's buffering. Every SDK message arrives as an `event: message` line with a `data:` line of JSON under it, and the response is complete when `event: done` appears with an empty `data:` line.
4. Read the reply. In the notebook's run it summarized both earlier turns, because a volume mount had preserved `/data` through the restart.
5. Compare identifiers. The final result event carried `77597263-a169-4236-b3d4-8ec14f90fd2b`, matching the turns before the restart, so the server had resumed the SDK session behind the URL name `demo-1` instead of opening a new one.

With `claude-sonnet-4-6`, this summary request called no tools. It finished with `num_turns` of 1, 7,108 input tokens, 447 output tokens and a `total_cost_usd` of about $0.028. The two earlier prompts ran web searches and each reported `num_turns` of 3.